An overnight evaluation of a contract-summarizing tool, which streams its responses from the Claude API, is still unfinished in the morning. One worker has sat on the same case for hours. The developer is puzzled, because she added a timer that aborts when no data arrives for a while.

That kind of timer measures inactivity, and a hung streaming connection can defeat it. The connection may go on emitting keepalives indefinitely, so it appears alive although the case never completes.

Her eval harness, the code around the model call, needs a hard wall-clock ceiling per case: a limit on total elapsed time that ignores whether the stream looks live. Only a ceiling on total case time reclaims the worker slot. The clock covers the whole case, and when it expires the attempt is logged to `errors.jsonl` as a timeout, not graded as a zero.